`oss-review`, a skill in the ip-legal plugin of Anthropic's claude-for-legal repository, treats "internal only" as software used solely inside the company and not distributed outside it. Under that deployment model, the skill says, most copyleft does not trigger, because there is no distribution. It adds two qualifications: attribution for permissive licenses is still good hygiene, and AGPL still triggers if users outside the company interact with the software over the network.